**An approval, an API and a feature switch**

Anthropic's approval for Access Transparency, an active Compliance API and the feature being turned on for the organization all have to be in place before a company puts its own Google Cloud KMS key to use. This holds whether it works in Claude Enterprise, Claude Platform, or Claude Models on Google Cloud (Anthropic managed). The feature in question is customer-managed encryption keys (CMEK).